**`thread_not_found`: causes tied to the previous response**

The 404 code `thread_not_found` means the Claude API can't continue a message thread, the beta feature (`message-threads-2026-08-12`) that stores a conversation for a short time. Its causes include:

- The thread expired.
- The previous turn was served but not stored, such as a response ending in a tool call cut off by `max_tokens`.
- A fallback model wrote the previous response.
- The previous response is still generating.
- The previous response holds a `compaction` block, or the new messages hold one with a summary.